# Configuration review: Entra broker sign-in for Claude Desktop on 3P

A colleague proposed these values for Claude Desktop on 3P (Claude Desktop with third-party inference) on Google Cloud's Agent Platform, formerly Vertex AI. A bootstrap server will deliver them to Windows, macOS and Linux devices.

```text
inferenceVertexWorkforceAudience     <workforce-pool provider audience>
inferenceVertexWorkforceAuthFlow     broker
inferenceVertexWorkforceOidc
    issuer                           https://login.microsoftonline.com/{tenant-id}
    scopes                           openid profile email offline_access
```

**Blocking: `clientId` is missing.** `inferenceVertexWorkforceOidc` (since 1.10628.0) describes the OpenID Connect provider where users sign in before the app trades their ID token at GCP STS. It requires `clientId`, the OAuth client ID of the desktop app registration, which is a public client using PKCE.

**Blocking: the issuer is incomplete.** `broker` needs Microsoft Entra ID with `issuer` equal to `https://login.microsoftonline.com/{tenant-id}/v2.0`. Append `/v2.0` and substitute the tenant ID.

**Blocking: Linux devices.** The broker is Web Account Manager on Windows and Company Portal on macOS. It can satisfy Conditional Access device and token-protection policies, but it does not work on Linux. Give those devices `browser`, the default of `inferenceVertexWorkforceAuthFlow` (since 1.25927.0), which signs in through the system browser. For that flow, register `http://127.0.0.1/callback` in Entra; with other providers the form is `http://127.0.0.1:<port>/callback`.

**Plan for approval.** The audience and the OIDC object are consent-required keys, as are `inferenceVertexWorkforceUserProject`, `inferenceVertexOAuthClientId` and `inferenceVertexBaseUrl`. Delivered by bootstrap, they wait for the user's approval unless machine-scoped device management set the server's address, and `trustBootstrapDelivery` overrides that default. Setting them in an MDM profile, the local configuration file or the Enterprise Admin Console avoids approval.

**Minor: `scopes` repeats the default.** The listed scopes are exactly what the app uses when the attribute is absent, so the line can go.